**Comparing Paired Tool Names in the Kpler MCP Connector**

Many tools in the Kpler plugin for Claude, an MCP (Model Context Protocol) connector to Kpler's maritime and commodities intelligence, have names that differ from a sibling's only at the end. Setting those pairs side by side makes the tool list easier to keep straight.

**Historical versus latest.** Vessel tracking by AIS (Automatic Identification System) is served by exactly one pair, `kpler_get_ais_historical` and `kpler_get_ais_latest`.

**Series versus vessels.** Three topics each appear twice, once with the ending `_series` and once with `_vessels`. Congestion has `kpler_get_congestion_series` and `kpler_get_congestion_vessels`. Fleet development has `kpler_get_fleet_development_series` and `kpler_get_fleet_development_vessels`. Fleet utilization follows the same pattern with `kpler_get_fleet_utilization_series` and `kpler_get_fleet_utilization_vessels`.

**Freight breaks the pattern.** The two freight tools do not mirror each other. One is `kpler_get_freight_fixtures`, and the other is `kpler_get_freight_metrics_series_alt`, which ends in `_alt`.

**Timeseries versus rolling timeseries.** Among the six arbitrage tools, `kpler_get_arbitrage_timeseries` and `kpler_get_arbitrage_timeseries_rolling` form a pair separated only by the `_rolling` suffix. The remaining four stand alone: `kpler_get_arbitrage_benchmarks`, `kpler_get_arbitrage_combinations`, `kpler_get_arbitrage_products`, and `kpler_get_arbitrage_regions`.

Taken together, these groups account for sixteen of the tools on the connector's marketplace listing: two for AIS, eight for congestion, fleet and freight, and six for arbitrage.